**Questions members ask about Claude Enterprise connectors**

Connectors let Claude reach other applications, such as a drive, wiki or ticket tracker. These answers are for admins fielding questions during a rollout.

**Can Claude change my documents now?**
That depends on the access level. Read access, the lower-risk one, lets Claude see the system: it can fetch a doc, search the tracker or read a dashboard. Write access goes further and lets Claude file a ticket, edit a page or create an entry. With write access Claude acts as the member and can change or overwrite information in the connected application.

**Will I be asked before Claude writes something in Cowork?**
Yes, unless the setting Allow "Always allow" for connector tools is on. With it off, a member working in Cowork confirms each write.

**Do I have to use a connector that was just announced?**
No. The announcement means the connector is available, and each member still chooses whether to turn it on. Admins should announce every connector as it is made available and make this point clear, since members notice the moment Claude can access data directly.

**How do I get a connector that isn't offered yet?**
Ask the organization's named access owner. Admins should route requests for new connectors through that person.

**What happens to connector access when someone leaves?**
Offboarding runs through the organization's identity provider. That holds whether members connected their own accounts or the organization uses Enterprise-managed authorization (EMA), which provisions access centrally through the identity provider for connectors whose provider supports it.